**If I restrict a connector for our organization, can someone get around it by letting Claude Tag use their personal copy in a Slack channel?**

No. A restriction you place on the **Connectors** admin page, at `claude.ai/admin-settings/connectors`, also holds when Claude Tag, the Claude app that works in Slack channels, draws on a member's own claude.ai connectors in a channel. That makes this page the place to block a connector for everyone. It works connector by connector, though. Claude can still use a member's unrestricted connectors for that member's requests once the member allows it, and no organization setting turns personal connectors off in channels altogether.